A startup's technical lead finds several files in the folder after a model comparison on tau2-bench. She has one question: which of them should she open and forward to her co-founder?

The answer in the eval-audit-and-sweep skill, part of Anthropic's "Picking the Right Model" workshop, is `sweep_report.html`. The skill names this file as the deliverable that Claude should point the user at. It is self-contained: it holds a data table along with the three plots, which are inlined as base64, so the images travel inside the HTML. The standalone images, `sweep_tokens.png`, `sweep_cost.png` and `sweep_latency.png`, serve a different purpose and are meant for embedding elsewhere. If she later needs only the cost chart for another document, `sweep_cost.png` is the one to take.